**Q: A bug left my agent looping against the Claude API all weekend. Should I expect a nasty surprise on my Claude Max subscription statement?**

No. Claude API usage is never charged to a Max, Ultra, or Team plan. The loop spends the plan's included monthly API credits first, then any credits purchased for the linked Claude Console organization. If auto-reload is on, it adds credits to that purchased balance. Once neither kind of credit is left, the organization's API requests stop until the next monthly API credits arrive.

One arrangement behaves differently. When an organization is invoiced through Anthropic sales, usage beyond the API credits is billed as usual, so a runaway loop there does lead to billed usage.